A computer science lecturer is planning a lab on connecting language models to outside tools. Search results turn up dozens of half-finished projects, and he wants a short, official list with code his students can read.

The current official reference servers for the Model Context Protocol (MCP) give him that list. An MCP server lets a language model securely access tools and data sources, and there are seven current reference servers: Everything, Fetch, Filesystem, Git, Memory, Sequential Thinking and Time. All of their code lives in the `modelcontextprotocol/servers` GitHub repository, in one folder each under `src/`: `src/everything`, `src/fetch`, `src/filesystem`, `src/git`, `src/memory`, `src/sequentialthinking` and `src/time`. He can assign each lab group one folder, for example https://github.com/modelcontextprotocol/servers/tree/main/src/time for the group studying Time.